An agent on Claude Fable 5.2 might list remaining steps, offer to continue, or halt at a timeout instead of completing its job. Early stops like these become more likely as the effort level drops. When running agentic work at `low` or `medium`, include finish-the-task instructions in the system prompt. One line from the suggested wording reads:

```text
If you notice yourself inviting the user to redirect you or offering to wait, instead proceed on the next part of the task.
```